**Q: None of my slow MCP calls ever turn into MCP Tasks. What should I check?**

Check three prerequisites in Claude Managed Agents (beta, header `managed-agents-2026-04-01`):

1. The session has async tools.
2. The MCP server supports the MCP Tasks extension.
3. The MCP server supports protocol version `2026-07-28`.

An MCP Task is a call that the MCP server runs so that it can last longer than the usual time limit for an MCP tool. Even with all three prerequisites met, the MCP server determines which calls become MCP Tasks. If the setup is right and a particular slow call still runs as an ordinary call, look at the MCP server's choice for that call.